A changelog is a useful follow-up request after Claude extends or modifies a spreadsheet model. The user asks Claude for a summary of every change made to the file: what was added, which formulas were extended, and which assumptions should be called out as new. Documenting the changes this way makes future handoffs cleaner and protects the user if questions come up later.